**Q: Our identity team is rotating credentials next month. I figured Claude SSO is set-and-forget, so nothing to do on our end, right?**

There is something to do. When your Identity Provider's credential expires or is rotated, you need to update it in Claude or Claude Console to keep single sign-on (SSO) working. The credential depends on the connection type: SAML connections use an X.509 signing certificate, and OpenID Connect connections use a client secret.

The update is made through "Manage SSO" in the **Authentication** section of your settings, on Team plans, Enterprise plans and Console organizations alike. Timing matters if **Require SSO** is on: once the certificate or client secret has expired, no one in the organization can sign in to update it, so rotate it ahead of the expiry date.